The Intralinks DealCentre AI MCP server on the Claude marketplace can pull document insights that were generated by AI for files in a DealCentre AI data room. Its listing gives four examples of these insights: classification, summaries, keywords and redaction detection. DealCentre AI is the Intralinks platform used for M&A due diligence and other secure financial transactions.